Sessions approaching or beyond their idle limit can be given a new start on self-hosted Claude Managed Agents without altering anything about them. The step is done as an administrator and is repeated for every session that is idle or `paused`. For an agent under a pause, it belongs after the status reaches `paused` and directly ahead of unpausing. The mechanism is an update session request that carries no changes.